**How do I get the server's Deployment name?**

*Restoring a self-hosted Claude Managed Agents backup on Kubernetes. The commands use `$server`. What goes in it?*

The variable `$server` holds the name of your server's Kubernetes Deployment. Look it up in the `cma-server` namespace by its role label, then print it to confirm:

```bash
server=$(kubectl -n cma-server get deployment -l anthropic.com/role=server -o jsonpath='{.items[*].metadata.name}')
echo "$server"
```

Later restore commands, such as the one that scales the servers down before the database swap, use this value. When `echo` prints nothing, verify that `kubectl` is pointed at the cluster where your self-hosted Claude Managed Agents deployment runs.